**"The AI-native SDLC playbook": its conclusion**

"The AI-native SDLC playbook," written by Louis Claxton and dated August 21, 2026, covers the software development lifecycle (SDLC), the process that takes software from idea to production. It concludes that models and harnesses have become more advanced, which lets organizations transform the entire lifecycle and not just how they produce code. In its account, this transformation keeps human judgement central and considers the governance and regulation requirements of large enterprise organizations. Its summary reads: "The loop keeps running. Human judgement stays above it."